**I'm drafting the roster for a specialist AI team at our retail chain. Which roles does Anthropic say belong on it?**

Anthropic's Enterprise AI Transformation Guide for Retail calls such a team a center of excellence, a group dedicated to sustaining and expanding AI capabilities, and it names three roles to include. Technical architects bring an understanding of system integration and data flows. Domain experts, drawn from each major function, translate business needs into AI opportunities. Data scientists optimize model performance and identify emerging capabilities.